Every log source at a vineyard-management software company is normalized to one open, shared event format before storage. The developer adding Claude's security sign-off records sits down to invent a field-by-field translation by hand.

The shared format is the Open Cybersecurity Schema Framework (OCSF), and Claude Platform's Security posture activities can be stored as OCSF events. Anthropic documents a mapping of their fields for this case, in the guide "Map Security posture events to OCSF", so the developer can follow it.

The mapping is useful when porting alerts as well. The sample Security posture detection rules use the Compliance API Activity Feed's field names, such as `type`, `status`, `action` and `actor.type` on `org_security_control_attestation_updated` activities, and the guide maps the activities' fields to OCSF. The Compliance API has to be enabled to obtain the activities.